**Pull request: mount the backend repository next to the frontend (Claude Managed Agents, PHP)**

*Summary.* Our Claude Managed Agents sessions (beta) could see only the frontend code, so tasks that touch an API and its caller stalled. This change gives each session both codebases.

*Approach.* A single session accepts several repositories. Its `resources` array takes one `github_repository` entry for each, and every entry carries its own `url`, `mount_path` and `authorization_token`.

```php
$resources = [
    [
        'type' => 'github_repository',
        'url' => 'https://github.com/org/frontend',
        'mount_path' => '/workspace/frontend',
        'authorization_token' => 'ghp_your_github_token',
    ],
    [
        'type' => 'github_repository',
        'url' => 'https://github.com/org/backend',
        'mount_path' => '/workspace/backend',
        'authorization_token' => 'ghp_your_github_token',
    ],
];

$session = $client->beta->sessions->create(
    agent: $agent->id,
    environmentID: $environment->id,
    asyncTools: ['type' => 'enabled'],
    vaultIDs: [$vault->id],
    resources: $resources,
);
```

*What did not change.* The agent definition is untouched, since repositories attach to the session and not to the agent. We still pass the stored agent ID, the environment ID, `asyncTools` and `vaultIDs`, the list of vaults that hold MCP server credentials.

*Notes for reviewers.* Each entry follows the single-repository shape, which has four keys: `type`, `url`, `mount_path` and `authorization_token`. A one-repository session would use the same array with, say, `https://github.com/org/repo` mounted at `/workspace/repo`. The token is repeated in the second entry on purpose, because the field belongs to each entry. The keys inside the entries are snake_case, while the method's own named arguments, such as `environmentID`, are camelCase. The code targets PHP SDK 1.0.0 or later.